**Q: I run ads on Spotify and a colleague mentioned there's something that lets you handle them from inside Claude. What is it, and will it go changing my account on its own?**

Your colleague probably means Spotify Ads by Markifact, a plugin listed in the Claude marketplace. It lets you create Spotify Ads, manage them and report on them while working in Claude. On your second question, Markifact's listing is explicit: "Every change waits for your approval." So by the listing's description, a change to your Spotify advertising is held until you approve it, and it does not go through on the plugin's own initiative.